Knowing a version alone is not enough to reach it on Claude Platform, because the Skills API nests versions under the skill they belong to. Code that fetches or removes a version has to supply two values, the skill ID first and the version second. Fetching uses `GET` and is called Get Version, while removing uses `DELETE` and is called Delete Version. The two values slot into the same URL template in either case:

```text
/v1/skills/{id}/versions/{version}
```